A deal coordinator emails a fresh attachment each time the seller uploads another folder, and half the team is now reading an old version of the findings.

A diligence summary goes stale as soon as more documents arrive. Claude Cowork can publish the document index and material-issues list as an artifact, which gives the deal team one link. The coordinator asks:

```
Publish the document index and material-issues list as an artifact for the deal team. Re-run it against the connected data room and keep a short "what's new since the last run" note at the top.
```

The re-run works from the connected data room, and the short note at the top shows readers what has changed since the previous run.